**How to get a weekly company digest from Claude**

*Step 1: Connect your workspaces.* Claude cannot build a company newsletter without access to the places where your news lives. Open Settings > Connectors, then find and enable three things: the Slack connector, the Google Drive integration and the Gmail integration. This setup is required.

*Step 2: Describe the issue you want.* A good request has three ingredients. State the week to summarize, point to the channels or topics you care about most, and ask for an interactive publication with data visualizations that show data and trends. For instance:

```
Create a weekly digest for Oct 14-20 for my company. Focus on
product updates and leadership decisions. Make it an interactive
publication and include data visualizations where useful.
```

*Step 3: Let Claude do the reading.* Claude goes through the connected channels, picks out the important discussions and arranges the updates into topic-based sections. You receive one clear account of the week, with no need to assemble it from individual messages.

*Step 4: Get it to readers.* When the digest comes back as an artifact (in Claude Academy's example, an interactive HTML publication), you have three ways to distribute it:

- Share the artifact link. People you invite need a Claude account.
- Convert the digest to PDF for printing.
- Ask Claude to post a condensed version to Slack.